An agent harness that appends the same instruction after each `tool_result` risks having it disregarded, even though the developer wrote it and it arrives in a mid-conversation system message. The problem is the pattern of following every single tool result, and the fix is to stop sending a reminder after each one. The model for which this warning holds is Claude Sonnet 5.5.